Priya manages laptops for a logistics company's engineering team. Developers there install their own Claude Code plugins, and she wants to know whether she must switch something on so those plugins cannot override the company's hooks and permission rules.

Usually she doesn't. Claude Code ships a built-in mod, a plugin driven by a hooks module, called `sec-default`, which keeps an organization's settings out of reach of person-installed plugins. The CLI seats it first in the prepend tier, the organization's tier above the user tier where personal plugins sit. This happens wherever hooks modules load in any of these cases: the machine has managed settings or a `managed-mcp.json`, the organization is on Team or Enterprise, or the HIPAA mod is on, in which case `sec-default` sits right behind that mod. The exception is managed settings that define `prependPlugins`; that list then decides. Priya's laptops carry managed settings without that key, so the mod is seated.